Rafael is picking a model for an agent that audits long chains of shipping records. He plans to clear old tool output automatically and save notes to files, and he wonders whether the model itself has any sense of how much room is left in a conversation.

Anthropic addressed this on September 29, 2025, when it introduced context editing and the memory tool on the Claude Developer Platform. Context editing clears stale tool calls and results near token limits, and the memory tool stores information in files outside the context window. Anthropic said that Claude Sonnet 4.5 enhances both capabilities with built-in context awareness.

Context awareness means that Claude Sonnet 4.5 tracks available tokens throughout conversations, which according to Anthropic lets it manage context more effectively. The claim is about that specific model version, which is the detail Rafael needs for his choice.